The `iter_` methods on a `.with_streaming_response` response in the Anthropic Python SDK number three: `.iter_bytes()`, `.iter_text()`, and `.iter_lines()`. Each one delivers the HTTP body in pieces instead of all at once. A synchronous client loops over them with `for`, while the async client uses `async for`.

```python
# client is an Anthropic() instance
with client.messages.with_streaming_response.create(
    max_tokens=1024,
    messages=[{"role": "user", "content": "Hello, Claude"}],
    model="claude-opus-5-6",
) as response:
    for line in response.iter_lines():
        print(line)
```